Three nearly identical Python functions sit in Mei's codebase at a language-learning startup: one for a grammar coach, one for a conversation partner and one for plain questions. They differ only in the role text typed directly into each Claude API call.

That role text is a system prompt, the plain string that guides how Claude responds. Mei can replace the copies with one reusable function by accepting the system prompt as an optional parameter rather than hard-coding it. One detail needs care: the Claude API doesn't accept `system=None`, so the function adds `system` to the request only when a value is given.

```python
def chat(messages, system=None):
    params = {
        "model": model,
        "max_tokens": 1000,
        "messages": messages,
    }
    if system:
        params["system"] = system
    message = client.messages.create(**params)
    return message.content[0].text
```

The coach and the partner pass their own strings, and plain questions pass nothing.